**Q: We run a tool-calling claims agent on the Claude API. Can I push the whole agent through the Batch API for the half-price rate?**

The agent loop itself doesn't fit, because Batch API requests are single-shot and there is no mid-batch tool loop. The Batch API processes a set of requests asynchronously within 24 hours and bills every token at 50% off, so look for a step that needs only one request per item.

The natural fit is an initial classification or triage pass. Every claim gets a fast read, and the result decides which claims need the full agent. A triage prompt for that pass could be:

```python
TRIAGE_PROMPT = (
    "Triage this claim in ≤2 sentences: coverage likely? any red flags? recommended next step?"
)
```

Send that pass as a batch, then run the tool-using agent on the claims that triage selects.